A firewall administrator at a manufacturing plant has been told to close off public script servers such as `unpkg.com` and `cdnjs.cloudflare.com`. Engineers there use Claude to generate small interactive tools. His firewall can either refuse a request outright or quietly ignore it, and he has to pick one.

He should refuse it outright. Artifacts in Claude Desktop and claude.ai load JavaScript libraries from six hosts: `cdnjs.cloudflare.com`, `cdn.jsdelivr.net`, `cdn.tailwindcss.com`, `code.jquery.com`, `unpkg.com` and `cdn.plot.ly`. When these are blocked, a fast rejection makes the library request fail at once. The rejection does not rescue the artifact, however. A blocked library has no fallback, so the engineers should be told that the parts of an artifact relying on a library, such as React or a charting package, will not work.